**One week, 9,830 conversations**

A 7-day window in January 2026 supplied Anthropic with 9,830 Claude.ai conversations, all anonymized and all containing several exchanges between the user and Claude. Using Anthropic's privacy-preserving analysis tool, researchers marked each of 11 AI fluency behaviors as present or absent, with no limit of one behavior per conversation. The findings held steady from one day of the week to another and between the sample's different languages. That measurement became the AI Fluency Index, which Anthropic released in February 2026.